**User typed "any news?" after Claude ended its turn with async jobs running. Where does their text go relative to the results?**

Last. With async tools on the Claude API, a late result is a `tool_result` block for an earlier call, and as in every `user` message, those blocks come before any text. If several are ready, their order among themselves is up to you. The user's words follow in the same message.

If no result is ready yet, send the user's message as usual, and the call stays running. Claude Haiku 5.5 is an exception when a result is ready: send the result in a request of its own, then the user's text after Claude's response.